An admin can decide, for a single GitHub organization, whether its Claude Approvals policy applies and which repository holds it. When the admin changes either choice, the Claude Compliance API activity feed logs an entry that identifies the GitHub organization by its numeric ID in `github_account_id` and reports in `enabled` whether the policy is in force once the change is made. The entry's type is `claude_code_approvals_org_policy_updated`, which can serve as a filter:

```
GET /v1/compliance/activities?activity_types[]=claude_code_approvals_org_policy_updated
```